**`budget_reached` and a run that ends during the pause**

A `budget_reached` idle shows a Claude Managed Agents (beta) session paused at its budget. A dynamic workflow run can still end during that pause, but the agent's usual turn on the run's ending notice (the server's off-stream notice that the run finished) is held back. The turn takes place only after the client raises the budget or removes it. When raising it, note that the budget amount is in cents, so "500" is $5.